**Q: We listed approved domains for the Claude Code sandbox in our managed policy, but developers can add their own. How do I make our list the only one that counts?**

Any settings level can set `sandbox.network.allowedDomains`, so the list alone isn't a lock. The lock is a separate key, `sandbox.network.allowManagedDomainsOnly`, which Claude Code reads only from a managed source:

```json
{
  "sandbox": {
    "network": {
      "allowManagedDomainsOnly": true
    }
  }
}
```

With it on, the sandbox's network allowlist honors only managed allow entries, such as your managed `allowedDomains` and managed `WebFetch(domain:...)` allow rules. Other domains are blocked automatically for sandboxed commands. This is one of several managed-only keys whose job is to lock another key, and it has no effect in a user or project settings file.